**Catching bugs in GitHub pull requests with Claude**

A team that wants logic errors, security vulnerabilities, broken edge cases, and regressions flagged in its GitHub pull requests can have specialized agents read each change against the whole codebase. Every issue that the agents find shows up as an inline comment on the affected lines. The feature that provides this is Code Review for Claude Code, offered to Team and Enterprise organizations that don't have zero data retention turned on.